**Filling in our model inventory sheet. For Claude Fable 5.1 I need launch date, status and end-of-life date.**

Enter these values:

| Field | Claude Fable 5.1 |
| :---- | :---- |
| Released | September 1, 2026 |
| Status | Active (legacy) |
| Retirement | Not sooner than September 1, 2027 |

Copy the retirement wording as it stands, because September 1, 2027 is the earliest date on which the model could be retired. Recording it as a fixed shutdown day would be wrong. The status has two parts: Claude Fable 5.1 is active and remains available, and it is legacy, with Claude Fable 5.2 as the current Fable model.